A ski resort's guest messaging team has a Terraform pull request that adds a few lines to give the lift-status feature its own workspace. Before merging, the author asks whether the account that runs their applies has enough access for this kind of change.

The team uses Claude Models on Google Cloud (Anthropic managed), so its Anthropic Terraform provider block sets `platform = "google_cloud"` and authenticates with Application Default Credentials. The new lines look like this:

```hcl
resource "anthropic_workspace" "lift_status" {
  name = "lift-status"
}
```

On this platform, resources that act on the whole organization require `roles/claude.admin`. `anthropic_workspace` is one such resource, and `anthropic_external_key` is another. The account behind the credentials needs that role before the apply. The resource also belongs in a configuration separate from the one whose provider block will use the new workspace's ID.